Model IDs that a self-hosted Claude Managed Agents server sends to Amazon Bedrock begin with `us.anthropic.` by default. After a switch to `inference.api: messages`, the Claude in Amazon Bedrock (`bedrock-mantle`) endpoint, the default leading text becomes `anthropic.` instead. To put different text before each model ID under the `bedrock` provider, set `inference.model_id_prefix`, whose environment variable is `CMA_INFERENCE__MODEL_ID_PREFIX`.